To see who is in an organization from Go code, a program requests a page of users, typed `*pagination.Page[anthropic.BetaOrganizationUser]`, from GET /v1/organizations/users. The Anthropic Go SDK method for this is the beta `client.Beta.Organization.Users.List`, with `anthropic.BetaOrganizationUserListParams` as its query. Taking a user out is a DELETE on /v1/organizations/users/{user_id}, and the method is named `Remove`. It needs just the user ID after the context and yields `*anthropic.BetaOrganizationUserRemoveResponse`.

```go
page, err := client.Beta.Organization.Users.List(ctx, anthropic.BetaOrganizationUserListParams{})
removed, err := client.Beta.Organization.Users.Remove(ctx, userID)
```